If you subscribe to an event type that organization webhook endpoints don't accept, the error tells you what you could have sent. Requests to `/v1/organizations/webhooks` (Claude API, beta) fail with status `400` when such a type appears, and the message contains the list of accepted types. Compare that list with the values you put in `enabled_events`, then correct the request.